Fetched web pages bring boilerplate with them, and images can be larger than a task needs. Either one adds input to a Claude API request without helping Claude answer. For pages, the web fetch tool can leave the boilerplate out, a capability named dynamic filtering. For screenshots and other vision inputs, the fix is to bring them to the right size, which is called image resizing. Both belong to input trimming, which rarely costs output quality.